**I assume `/apollo:sequence-load` just picks the closest match when two of my Apollo sequences have similar names?**

No, the choice is left to you. The `sequence-load` skill in the Apollo plugin for Claude Code and Cowork looks up the target outreach sequence with the tool `mcp__claude_ai_Apollo_MCP__apollo_emailer_campaigns_search`, setting `q_name` to the sequence name you typed. When that search returns multiple matches, or no match at all, the skill tells Claude to show all available sequences in a table with Name, ID and Status columns and to ask you to pick one.